A university's systems administrator tries to stop staff from asking for an old note-taking integration in Claude. His key and beta header worked a minute earlier for another integration, yet this call answers `404`. He then notices that the listing has disappeared from the directory.

The Set Connector Request Block endpoint, `POST /v1/organizations/connector_request_blocks/{directory_connector_id}`, can block only a connector that the connector directory lists and shows to the organization. Any other connector returns `404`, which explains his result.

There is a second route for a connector that the directory no longer shows. He denies the connector's Connector Request with `block`, using the Deny Connector Request endpoint, and that sets the block. The Connectors API is in beta, available to Claude Enterprise organizations only, and not available to Claude Platform (Claude Console) organizations or those with HIPAA readiness enabled.